# Troubleshooting: Claude Managed Agents after a move to Claude Platform on AWS

These symptoms can appear when a setup built for first-party Claude Managed Agents is pointed at Claude Platform on AWS, the Anthropic-operated platform accessed through an AWS account.

**A long-running session doesn't continue.** Check how long it has gone without a user event. Autonomous running is capped at 6 hours on Claude Platform on AWS, and the session then needs reauthentication. Send the session a user-role event of any kind to reauthenticate it.

**Session creation is rejected when a memory store is included.** Look at the environment type. First-party Claude Managed Agents allows memory stores on both cloud and self-hosted environments, while Claude Platform on AWS allows them on cloud environments only. Either drop the memory store from the self-hosted session or run the session on a cloud environment.

**A self-hosted worker can't authenticate.** The worker may still be presenting an environment key generated in the Claude Console, which the Claude Platform on AWS endpoint doesn't accept. Switch it to AWS IAM credentials (SigV4 signing) or to an API key generated in the AWS Console.

**An OAuth-authenticated client fails.** OAuth isn't a supported method on this platform, and requests need SigV4 or an API key. Signing in with Claude (beta) is also absent. An app that supports it has to be created in an organization on the first-party Claude API.

**An MCP server behind a tunnel is unreachable.** MCP tunnels are not currently available, and the platform supports only MCP servers exposed over the public internet.

**Another feature seems to be missing.** Fast mode, OpenAI-compatible API endpoints, linked billing (beta), and workload authorization grants (beta) are currently unavailable as well.